# Porting guide: thread helper names across the Claude SDKs

Teams that rewrite an agent in another language can keep the logic of the SDK thread helper, which manages a message thread (beta, header `message-threads-2026-08-12`) for the Messages API, but must change several identifiers.

**The option for unsupported requests.** A `thread_unsupported_request` error is raised to your code unless you create the helper with this option. With it, the helper carries on without the `thread` parameter.

| Language | Option | Value |
| --- | --- | --- |
| Python | `unsupported_request_behavior` | `continue_unthreaded` |
| TypeScript, PHP | `unsupportedRequestBehavior` | `continue_unthreaded` |
| Java | `unsupportedRequestBehavior` | `CONTINUE_UNTHREADED` |
| Ruby | `unsupported_request_behavior` | `:continue_unthreaded` |
| C# | `UnsupportedRequestBehavior` | `ContinueUnthreaded` |
| Go | `UnsupportedRequestBehavior` | `BetaMessageThreadUnsupportedRequestBehaviorContinueUnthreaded` |

Port your handler for `thread_fingerprint_mismatch` as well, because that error also reaches application code.

**Resuming a paused turn.** When a response stops with `pause_turn`, call the send method with no messages. The method is `send()`, except in Go and C# (`Send()`) and Ruby (`send_message()`).

**The beta tool runner.** The runner uses a message thread unless told otherwise, and a runner that creates its own thread applies the `continue_unthreaded` behavior by default. Switch the thread off when you create the runner:

```text
Python       tool_runner(..., thread=False)
TypeScript   toolRunner({ ..., thread: false })
C#           ToolRunner(parameters, tools, thread: false)
Go           BetaToolRunnerParams{DisableThread: true}
```

If the port replaces a tool runner with a helper that you create yourself, set the option explicitly to keep the runner's behavior after `thread_unsupported_request`.